**I'm about to point the MCP Inspector CLI at a server I don't trust. Could a malicious tool description inject escape sequences and mess with my terminal?**

No. All server-supplied content that the MCP Inspector CLI prints is made terminal-safe, covering tool and server names, descriptions, results, resources and error messages.

In human-readable text, control characters are swapped for visible stand-ins, so ESC appears as `␛`. In JSON output they are escaped as `\uXXXX`. As a result, a server can't use printed output to rewrite your terminal, set your clipboard or spoof the window title. The escaping doesn't alter your data: once the JSON is parsed, it is unchanged.